**Q: The blurb for DeepIP in the Claude marketplace mentions claim charts, which is exactly what my team needs. So I can have Claude build claim charts through this connector?**

You should not count on that. The opening summary of the DeepIP listing does say the connector can "run DeepIP claim-chart workflows for signed-in users," but the detailed description that follows says otherwise: "Claim-chart analysis, context creation, and document import are not available on this connector." It adds that "Every tool on this connector is read-only retrieval." The two passages disagree, and the detailed one is explicit about the limit. None of the 17 listed tool names mentions claim charts. What Claude can do through DeepIP is search and retrieve patents, file histories, prior art, decisions and related sources.